**How should I word a prompt so Claude gives me a clickable map of my course?**

*Terse version: need a sample prompt.*

Attach your syllabus and ask Claude for three things: the real dependencies between topics, where the order is flexible or locked, and what a click should reveal. This example is for a macroeconomics course:

```
I'm building a 15-week Intro to Macro syllabus and I keep second-guessing the order. Can you map out which topics actually depend on which — like, what do they need to get first before the later stuff makes sense? I want to see where I have flexibility and where the sequence is locked. If I click a topic, tell me if there's another common way to order it.
```

The final sentence tells Claude what you want to see when you click a topic.